**Decision guide: managing context length when you use async tools**

Async tools in the Claude Messages API let a tool call go on running while the conversation continues. You report on it with a running result while it is in progress, or a late result that arrives further on. Three ways of shrinking a long conversation behave differently around these calls.

**Compaction on demand (the `compaction` parameter): not available.** If `messages` holds a running result or a late result, setting `compaction` gets a 400 error. The error remains even when every call has already ended.

**Compaction at a token threshold (the `compact_20260112` edit): supported.** This edit is separate from the `compaction` parameter, so that restriction doesn't cover it. Choose it when you need a summary, and adjust how you prune history. Messages before a `compaction` block can ordinarily be dropped. If an async call was still running at the block, keep those messages so the call can still accept results, and go on keeping them after the call ends.

**Context editing (`clear_tool_uses_20250919`): supported, but it skips async calls.** Every async call stays in place along with all of its results, including calls that have ended. The retained results can keep the prompt over the default `input_tokens` trigger. In that state, each new ordinary result can clear an older one and invalidate the prompt cache again. Setting `clear_at_least` clears larger batches.

**Measuring the prompt.** Token counting accepts async tools under the same rules as a Messages request. The figure covers the wait tool (the `tools` entry that Claude calls to wait), the text that the API adds to results, and any call that Claude still receives after a compaction summary.